**I added a condition so my team could only pick Developer in the Claude Console on Claude Platform on AWS, yet they can still choose Admin. What did I miss?**

Look for a second IAM statement that also allows `aws-external-anthropic:AssumeConsole`, the permission for Claude Console sign-in. A wildcard such as `aws-external-anthropic:*` is one example. Any statement that allows the action without the condition permits both roles, even when a conditioned statement exists alongside it.

The restriction works when `AssumeConsole` is allowed only in a statement with a condition on `aws-external-anthropic:Capability`. That key takes `admin` or `developer`. For your team, keep the action in the statement conditioned on `developer`, and narrow or remove every other statement that allows it for those principals.